**I do the books for a handful of small businesses. If I ask Claude about a client's numbers through NumbersGame MCP and spot something to fix, I can deal with it right there in the chat, can't I?**

Yes, that is how its Claude marketplace listing describes it. NumbersGame MCP, also written Numbers Game, connects your QuickBooks Online and Xero books to Claude. The stated purpose is that you can ask questions about a client's ledger and then act on the answers in the same conversation. Asking and acting are both part of the connection, so a question about a client's bills can be followed directly by a change to the ledger.